**Q: I maintain an authorization server for MCP. After I fetch a client's metadata JSON from its URL, which checks are non-negotiable?**

Three validations are mandatory for authorization servers that support Client ID Metadata Documents under the MCP authorization specification, version 2026-07-28. In this mechanism the `client_id` is an HTTPS URL pointing to the client's JSON metadata. Your server MUST confirm that the `client_id` inside the fetched document matches that URL exactly. It MUST check any redirect URI presented in an authorization request against those listed in the document. Finally, it MUST validate that the document is valid JSON and contains the required fields, which are `client_id`, `client_name` and `redirect_uris`.